**Skipping the login shell for Claude Code's BashTool**

Users who did not want Claude Code's BashTool to go through a login shell got a switch for it on September 25, 2025, in version 1.0.124. The switch is an environment variable that takes effect when its value is `true` or `1`. Its name is `CLAUDE_BASH_NO_LOGIN`, and the `true` form looks like this:

```
CLAUDE_BASH_NO_LOGIN=true
```